**Why is there no refresh token in my Claude Platform OAuth token response?**

*New to this. I exchanged the code for my billing connection and got an access token, but the `refresh_token` field is missing. Did I break something?*

Probably not. For a billing connection, which lets your app bill a customer's Claude organization, Claude Platform OAuth (in beta) returns `refresh_token` only if the customer approved the `offline_access` scope. That scope is what grants your app a refresh token in addition to the access token.

On a billing connection, `offline_access` can't be requested by itself. It has to accompany `billing:attribution`, so the `scope` value in your authorization request becomes:

```text
billing:attribution offline_access
```

If you sent `billing:attribution` alone, a response without a refresh token is the expected result.